The connector map of Anthropic's Small Business plugin contains two rules against double counting. With two ledgers connected, skills read both, one is named the source of record for totals, and the two are never summed. With a storefront (Shopify or Square) and a payments connector (PayPal, Square or Stripe) both connected, an order and its settlement are one sale. Revenue comes from whichever the owner names as source of record, and the other supplies timing, fees or stock.